A designer at a comics publisher has finished helping with the lettering-suggestion tool and still works on two other Claude Platform projects. The admin wants to take away access to that one workspace only.

On the Claude Console Members page (`platform.claude.com/settings/members`), the **Workspace** dropdown decides what a removal means, so it comes first:

1. Select the lettering workspace in the **Workspace** dropdown. When the dropdown shows **All**, **Remove member** removes the person from the organization instead.
2. Open the three-dot **More actions** menu at the end of the designer's row and select **Remove member**.
3. Click **Remove** to confirm.

Two groups are exempt. Organization admins and organization billing members can't be removed from workspaces for as long as they hold those organization roles.